**Reusing one Claude request across cost centers**

*My variance commentary prompt in Claude worked well for one cost center. I have several more. Do I retype it every time?*

Turn it into a skill, a written procedure Claude follows for one task. A skill lets you run the same request for any cost center. In the chat where the request worked, send something like:

```
Save this request as a skill called variance-commentary. It should ask which cost center, month, and export to use, and keep the rest of this request as it is. It should not send or post anything.
```

When Claude finishes, save the skill. You can then run it by typing `/variance-commentary` in a chat.